To keep her worker attached while beekeepers walk out to check a hive, the developer of an apiary advice agent has been sending dummy messages every 50 seconds. A setting replaces that trick. A self-hosted worker in the Claude Managed Agents beta finishes with a session after 60 idle seconds by default, not counting idle time with a `requires_action` stop reason. The `ant` CLI worker changes the limit with `--max-idle`, and `EnvironmentWorker` has an option in each SDK:

| SDK | Option | Five minutes | No limit |
| --- | --- | --- | --- |
| Python | `max_idle` | `300` | `None` |
| TypeScript | `maxIdleMs` | `300_000` | `0` |
| Go | `MaxIdle` | `anthropic.Ptr(5 * time.Minute)` | `new(time.Duration)` |

With an `--on-work` script, `ant beta:worker poll` ignores `--max-idle`, so the flag belongs on the `ant beta:worker run` command that the script starts.